While drafting a surprise anniversary program for his theater company, stage manager Ellis keeps notes, scripts and generated drafts together in Claude. He wants to work on it alone for now and bring in the director later.

He should make it a private project. On Claude's Team and Enterprise plans, choosing "Only people invited" for a classic project means Ellis is the only user with access by default. Everything in the project, including its chats, project knowledge and artifacts, stays inaccessible to other members of the organization unless they are explicitly invited. When he is ready, he can invite the director through the project's "Share" button, provided admins haven't turned off project sharing. An invitation shares the project and its knowledge base, while Ellis's chats remain private unless he chooses to share them.